Guzzle's `'stream' => true` option is the remedy for a `streamStream()` call that never returns in the Claude Managed Agents PHP SDK (beta namespace). The default PSR-18 client buffers responses, and a session's event stream is open-ended, so a buffered request has no point at which to finish. A Guzzle client built with the option, handed over as the `transporter` request option, avoids the problem.

```php
$streamingClient = new GuzzleHttp\Client(['stream' => true]);
$stream = $client->beta->sessions->events->streamStream(
    $session->id,
    requestOptions: ['transporter' => $streamingClient],
);
```